The confirm button won't respond for a developer at a museum audio-guide company, and a notice sits beside the entry he wants to update. He considers deleting the entry and starting fresh.

On the Security posture page in claude.ai, this pattern belongs to the message "This attestation may have a comment that couldn't be loaded." An attestation is the value that a member saves on a control. The message is visible in two places, on the attestation itself and in the dialog box, where **Attest** cannot be clicked. Its wording or language on screen can differ from the quotation.

The first step is simple: reload the page and try again. Deleting the entry is the wrong move. Clearing the attestation might not end the message, and it deletes any comment on that attestation with no way to undo it. If the message survives the reload, he contacts the Anthropic account team.